For a Claude Managed Agents agent that lacks `bash` and both web tools, one raw HTTP call is enough, with no SDK involved. The body keeps the `agent_toolset_20260401` toolset on, applies the `auto` permission policy and turns three tools off. Sent with cURL and the Managed Agents beta header, it goes to the `/v1/agents` endpoint:

```bash
HEADERS=(
  -H "Content-Type: application/json"
  -H "x-api-key: $ANTHROPIC_API_KEY"
  -H "anthropic-version: 2026-10-21"
  -H "anthropic-beta: managed-agents-2026-04-01"
)

curl -X POST https://api.anthropic.com/v1/agents \
  "${HEADERS[@]}" \
  -d '{"name": "Restricted Agent", "model": "claude-opus-5-6", "tools": [{"type": "agent_toolset_20260401", "default_config": {"enabled": true, "permission_policy": {"type": "auto"}}, "configs": [{"name": "bash", "enabled": false}, {"name": "web_fetch", "enabled": false}, {"name": "web_search", "enabled": false}]}]}'
```